A UX designer notices that most of her week goes to interviews, sketches and planning meetings, with no code in sight. She assumes that news about AI at banks concerns programmers only, and asks a friend whether that is right.

Her friend points to Anthropic's November 9, 2026 article on JPMorganChase. It said that knowledge work with Claude was already underway at the firm. The reasoning it gave was that much of the product development lifecycle happens outside the code, and it listed four such activities: research, requirements, design and planning. Those describe much of the designer's week. The article, which covered JPMorganChase rolling out Claude to more employees beyond engineers, also described product teams turning requirements directly into engineering backlogs.